Forty corrections are needed in a company handbook, and the HR coordinator who collected them asks whether Claude should make them all at once or one at a time. The docx skill shown in Anthropic's November 19, 2025 article on creating Skills chooses a middle path. Its redlining workflow, which records edits as tracked changes in a Word file, tells Claude to group related changes into batches of 3-10. Each batch is implemented together in a single script, and Claude tests each batch before moving to the next. The skill gives three reasons. A smaller batch makes errors easier to isolate, so debugging stays manageable. Batches also allow incremental progress. Finally, a size of 3-10 changes maintains efficiency; in the skill's words, this batch size "works well".